**Interpreting results across Claude effort settings**

After running one sample at several Claude API effort settings, a developer sees one of three patterns. The lower setting may handle the workload, in which case the curve is called flat. The higher setting may deliver gains that justify its extra spend, which is a steep curve. Or particular tasks may change outcome depending on the setting, producing a mixed curve. These three labels are the readings of an effort sweep.